**What standard does the `/brief` skill set for what belongs in a brief, and does it paste in whole documents?**

The `/brief` skill in Anthropic's legal plugin sets two general rules. First, briefs should be actionable: "every item should have a clear next step or reason for inclusion". Second, they should be concise, and the skill's wording answers your other question: "Keep briefs concise. Link to source materials rather than reproducing them in full".

So a contract or memo that bears on a matter is to be linked, not copied in full. These rules appear among the skill's general notes rather than under one mode, so they cover daily, topic and incident briefs.